To bill a request that combines 1-hour and 5-minute cache breakpoints, the Claude API locates three token counts in the prompt. It finds where the final cache hit falls, using zero if there were no hits. It finds the final 1-hour `cache_control` block beyond that hit, reusing the hit's count if none follows. It also finds the final `cache_control` block of either lifetime. In prompt caching these counts are called, in that order, `A`, `B` and `C`.